**Cleaning up history has a price**

Tidying a transcript between requests looks harmless: strip last turn's reminder, shorten a tool result from twenty turns ago, let a size cap discard older media. On Claude Haiku 5.5, Sonnet 5.5+ and the other models with this check, every one of those steps removes something the Claude API had already received. Later `thinking` blocks carry a `signature` recording the fuller conversation, so they stop matching and become invalid. The rule at work is preserved thinking.